**Recovering from a cut-off tool use block in the Claude API**

A Claude API response sometimes ends with a tool use block that stops partway, because the output reached its token limit before the block was finished. The fix is to send the request again with a larger limit. The setting to raise is `max_tokens`. This retry advice appeared as a reference answer in the Claude Cookbook RAG guide's end-to-end evaluation, dated July 2, 2024, and it applies when the token limit is what caused the incomplete block.